Suppose a higher and a lower admin source both define `allowedMcpServers` for Claude Code. Only the higher source's list is used, and the lower source's servers are not appended. Five other keys work the same way: `allowedChannelPlugins`, `strictKnownMarketplaces`, `availableModels`, `allowedProviders` and the `fallbackModel` chain. Together, these six are all of the restriction allowlists. The chosen `allowedProviders` list is then still narrowed by the machine's own list. This is how such keys are handled when the managed setting `managedSourcesBehavior` is `"merge"`, which requires Claude Code v2.1.242 or later.